Priya maintains a booking backend with four other developers. Pull requests touch one file but break callers in another, and human reviewers who read only the diff keep missing it. She wants a reviewer that looks at the whole repository and points at the exact line that is wrong.

Code Review for Claude Code fits this need. It analyzes GitHub pull requests and posts its findings as inline comments on the lines of code where it found issues. A fleet of specialized agents examines the changes in the context of the full codebase, looking for logic errors, security vulnerabilities, broken edge cases, and regressions. Code Review is available on Team and Enterprise plans, except for organizations with zero data retention enabled. An Owner or Primary Owner of Priya's Claude organization enables it once and selects which repositories to include.